**What Slack users see when Claude Tag is off for the organization**

When a Claude organization has its **Enable Claude Tag in Slack** switch turned off in admin settings, or when the organization was not enabled for Claude Tag, mentioning `@Claude` in the paired Slack workspace produces a notice in place of a normal answer. Both conditions lead to identical wording: "Claude Tag has been turned off for your Claude organization (the one this Slack workspace is connected to). A Claude admin for that organization can turn it back on in Claude admin settings."